Ceviche MCP, the read-only plugin that links Claude to the Ceviche finance operations platform, can return totals, counts and averages that span a whole team's books. Ceviche's listing in the Claude marketplace describes these figures as "computed by Ceviche rather than estimated", so by Ceviche's account the calculation is done by the platform itself.